Product manager Rafael wants a simple directory of his team's brainstorming boards in Zoom, so that people can find a board and look it up without asking around. The directory changes nothing, and he wants a permission that only reads.

Two whiteboard read scopes fit, a scope being a named OAuth permission for a Zoom app. The partner-built Zoom plugin's classic OAuth scopes reference, in Anthropic's knowledge-work-plugins repository, describes `whiteboard:read` as "Get my whiteboard(s)" and `whiteboard:read:admin` as "Get account’s whiteboard(s)". Each is associated with the same two APIs: List all whiteboards and Get a whiteboard.

Because the API lists are identical, the descriptions decide the choice. A directory of Rafael's own whiteboards matches `whiteboard:read`. One that spans the account's whiteboards matches `whiteboard:read:admin`.